A game studio wants its Claude Managed Agents triage bot to file bugs in an issue tracker through the tracker's hosted MCP server. An MCP server exposes a service's capabilities as tools the agent can call. The developer has begun writing a startup script that drops the tracker token into a file in the container, assuming the agent must attach it to each call.

That script is unnecessary. In Managed Agents, MCP tool calls are routed through an Anthropic-side proxy. The proxy fetches the credential from a vault, Anthropic's managed credential store, and adds it to the outbound request. The token is never placed in the sandbox where the agent's code runs.

She creates a vault, adds an `mcp_oauth` or `static_bearer` credential keyed by the server's `mcp_server_url`, and passes the vault in `vault_ids` when creating the session. Vault credentials are the only way to authenticate MCP servers.